Before he rules on a new integration, a department head named Oyelaran wants to talk to whoever asked for it. So far he has been posting "who wanted this?" in the company chat and waiting. A colleague offers to add the answer to their Go dashboard.

The Anthropic Go SDK lists the requesters behind a connector request with the beta method `client.Beta.Organization.ConnectorRequests.Requesters.List`. Its arguments are a `context.Context`, the `directoryConnectorID` of the request and an `anthropic.BetaOrganizationConnectorRequestRequesterListParams` value. It calls GET /v1/organizations/connector_requests/{directory_connector_id}/requesters, and the result is `*pagination.PageCursor[anthropic.BetaConnectorRequestRequester]`, a cursor-paginated page of requesters, plus an error.

```go
var params anthropic.BetaOrganizationConnectorRequestRequesterListParams
requesters, err := client.Beta.Organization.ConnectorRequests.Requesters.List(ctx, directoryConnectorID, params)
if err != nil {
	return err
}
```